**`/demand-draft`: the matter-creation offer**

`/demand-draft` is a skill in the litigation-legal plugin of Anthropic's claude-for-legal GitHub repository that turns a completed demand intake into a draft demand letter. Once the letter is drafted and the post-send checklist is written, the skill tells Claude to assess the demand's materiality with a heuristic. Claude is then to offer to create a tracked matter in the plugin's matter log:

```
~/.claude/plugins/config/claude-for-legal/litigation-legal/matters/_log.yaml
```